Some organizations want to keep prompt caching in Claude Code and decide only how long cached content survives. The prompt cache holds request content that the API already processed, and after it expires the next message can cost more and take longer as the cache is rebuilt. Disabling caching is the wrong tool for this need. To govern the lifetime of the main conversation's cache, an administrator opens managed settings and sets `CLAUDE_CODE_PROMPT_CACHE_TTL` inside the `env` block.